Every morning, an operations team's assistant opens vendor status pages and summarizes outages. Its developer catches all browser exceptions in one handler that returns the same words, `Error: navigation failed`, whether the page was slow or the address was refused.

That handler discards information Claude could use. With the browser use tool (`browser_toolset_20260801`) on the Claude API, the application runs each browser action and reports failures as a `tool_result` with `is_error: true`. Claude reads the error text and adapts, so the wording should be specific. A message that names the URL, the kind of failure and the likely cause gives Claude something to act on, and the bare message does not:

```json
{
  "type": "tool_result",
  "tool_use_id": "toolu_01LeUTyqkhRxBFq1QTG3pkwN",
  "toolset_name": "browser",
  "is_error": true,
  "content": "Error: Navigation to https://example.com/status timed out after 30 seconds. The page may be unavailable."
}
```